**Exact message sequence for an advisor reminder after tool output?**

Three appends: the assistant turn, a user message with your `tool_result` blocks, then the reminder as a separate user message. This is for an agent loop using the advisor tool (beta), where the executor model consults a stronger advisor model. In Python, with `response` as the latest API response, `results` as your list of `tool_result` blocks and `NUDGE_TEXT` as your reminder string:

```python
messages.append({"role": "assistant", "content": response.content})
messages.append({"role": "user", "content": results})
messages.append({"role": "user", "content": NUDGE_TEXT})
```

Consecutive user messages are valid. In Anthropic's testing on Claude Haiku 4.5 and Sonnet executors, this shape behaved equivalently to placing the text as a sibling block in the tool-results message. It also keeps the reminder clearly distinct from tool output.